**A seasonal agent that's still on hold**

A ski resort put its snow-report agent on hold in April, and its sessions haven't run since. In September the operator upgrades self-hosted Claude Managed Agents on Kubernetes from 0.17.0 to 0.20.0 and wants to restore the old retention value right away.

Before the upgrade, the operator correctly set `dispatcher.retentionDays` to `0` and applied it to the old release, since 0.17.0 and earlier can delete files that a session still needs when the value is higher.

The paused agent adds a condition for anyone upgrading from 0.17.0 or earlier on Kubernetes: `dispatcher.retentionDays` stays at `0` until that agent's sessions have run again. Finishing the upgrade isn't the signal to raise it. For the resort, the value remains `0` until the snow-report sessions have actually run.